The founder of a wine cellar catalog worries that newcomers who add its connector in Claude will be sent to an approval page without ever seeing whose service they are joining.

Signing in with Claude, a Beta Service whose behavior can change, leaves this choice to the developer. When Claude's request reaches the catalog's authorization server with `idp_hint=claude`, the server may redirect the person straight to Claude's approval page. As an optional alternative, it can first show a Continue with Claude page on its own site. That page has one button, labeled with any of the allowed phrases. The catalog's name belongs on the page as well. Some visitors might come from a plugin, meaning a bundle of connectors and tools, that someone else published.